Text that Claude Opus 5.6 writes between one tool call and the next can live in a `thinking` block, and such blocks are called progress updates. When an agent loop returns tool results through the Messages API, every thinking block from the assistant turn goes back where it originally stood. That covers progress updates, and it covers blocks with no visible content as well. Thinking blocks that are edited, reordered, or partly dropped return a 400 error.